On Monday morning an event coordinator opens her new AI tool, looks at the empty prompt, glances at a long list of deadlines and closes the window again. She wonders why she froze when nothing about the tool seemed difficult. Anthropic's description of its webinar "Claude Cowork in an Hour: Where do I start?" gives an explanation for this moment. In Anthropic's account, people stall with Claude Cowork not because it is hard to use, but because "it can do anything" is surprisingly hard to act on for someone who has "forty things due and no idea which one to hand over first." The obstacle is the choice of a first task. Anthropic presents the on-demand, one-hour session as made for that situation and says viewers leave with a simple way to look at their own to-do list and know what goes to Claude Cowork next.